**What goes into the morning summary from the Greenhouse plugin, and where does the data come from?**

That summary is produced by the `daily-brief` skill in the Greenhouse plugin for Claude. It builds a recruiter's morning brief from Greenhouse applications and scorecards and shows it as a page. The brief lists decisions that are waiting and scorecards that were started but not submitted. It also picks out quiet candidates and new candidates, and it gives a status word for each req, meaning each job requisition.